If a skill in the law-student plugin produces output that feels off, the usual cause is a position in the student's practice profile that needs tuning, and the output will indicate which position. The practice profile is the configuration file created during the setup interview. This guidance is what the plugin's cold-start-interview skill, published in Anthropic's claude-for-legal GitHub repository, has Claude tell the student in its closing note; the note says "usually," not always.